# Design note: plugin visibility in Claude Code's OpenTelemetry events

Claude Code's telemetry treats plugins from the official marketplace differently from other plugins. A monitoring design has to account for this in two events.

## Metrics emitted by plugin hooks

`claude_code.hook_plugin_metrics` is logged when a hook belonging to an official-marketplace plugin emits metrics for an invocation. Its purpose is to let a team follow plugin behavior, such as finding rates, costs and durations, from the observability stack it already runs.

The event identifies its origin with `plugin_id`, written as `<name>@<marketplace>`, and with `hook_event`, the hook event type that produced the metrics. After those come the plugin's own metric keys, at most 20 of them. Every key name fits this pattern:

```text
^[a-z][a-z0-9_]{0,39}$
```

A name therefore starts with a lowercase letter and runs to 40 characters at most. Values are Boolean or numeric.

## Names on subagent events

`claude_code.subagent_completed`, logged when a subagent returns its result, includes `plugin_id_hash` and `plugin.name` when a plugin provided the agent. An official-marketplace plugin is named verbatim. Any other plugin is reported as `"third-party"`.

The `agent_type` attribute follows a parallel rule. Built-in agents and agents from official-marketplace plugins keep their real names, while all other agent names are replaced with `"custom"`.

One setting lifts both substitutions:

```bash
export OTEL_LOG_TOOL_DETAILS=1
```

Without it, a panel grouped by `agent_type` merges every in-house agent into a single `"custom"` row, and a panel grouped by `plugin.name` merges non-marketplace plugins into `"third-party"`.